**Q: I've been through enough SDK upgrades to be suspicious. My sense is that after bumping the Flutter Zoom Video SDK wrapper I should look again at names, signatures and error handling rather than trust my old code. Is that what's recommended?**

Your sense is right. The Version Drift checklist for the Flutter Video SDK, in the partner-built Zoom plugin from anthropics/knowledge-work-plugins, devotes two of its five steps to this. Step two says to re-validate API enum names and helper method signatures. Step four says to re-check event constants and error handling mappings. That gives four things to review in your code: enum names, helper method signatures, event constants and error handling mappings. The checklist comes with a warning that the Flutter wrapper, native SDKs and docs can drift independently.